Orchestration mode's fan-out default has an exception. In the Python example for the Claude API, the mode tells `claude-opus-5-6` to run a workflow of parallel subagents for every substantive task, but the word "substantive" limits it. A trivial or conversational request is answered by the lead agent alone, even while the mode is active. The instruction to stay solo comes from the mode reminder, a system message inserted mid-conversation. The mode itself is not an API parameter.